`BetaContextManagementConfig` configures context editing in the Claude API Java SDK. Context editing is a beta feature, so the request goes through `client.beta().messages()`, and the config's builder chain is handed to `.contextManagement(...)`:

```java
.contextManagement(BetaContextManagementConfig.builder()...)
```

The `...` stands for the remaining builder calls. The edit strategy is one of two types: `BetaClearToolUses20250919Edit` or `BetaClearThinking20251015Edit`.